The order of steps matters when an end customer of a Claude Platform product has applied for zero data retention (ZDR): the platform checks first and gives ZDR second. Linking a user profile in Anthropic's Verification Portal approves nothing by itself, so a completed link doesn't replace the check. What the platform confirms is the end customer's data retention exemption, which should be `active`.